Retrieving a result later is an architectural need across every type of Model Context Protocol (MCP) request, and a design limited to tools did not address it. A mechanism that can be attached to any request applies uniformly across the protocol and leaves room for future messages and features, subtasks among them. That mechanism is the task primitive, as introduced by SEP-1686 (created 2025-10-20), the Final proposal recording the experimental tasks feature shipped in the `2025-11-25` specification.